Two people run all the infrastructure at a freight logistics company on Claude Enterprise, and one of them has been asked to build a weekly export of staff conversations in Cowork and Claude Code. She has no appetite for hosting another always-on service.

The Compliance API's session endpoints suit her. Both families, local (sessions on users' machines) and remote (sessions in the cloud), work by pull: her script queries and exports over HTTPS when it chooses. Anthropic hosts the infrastructure, and the company's existing Compliance Access Key is enough.

OpenTelemetry logging for Cowork and Claude Code works by push. Data streams to an OTLP collector, an admin must first configure the OTLP endpoint and content-capture settings, and the company itself operates the collector and storage under its own retention policies. For retrieving session content, Anthropic recommends the Compliance API.